**New to this: why does Claude Code say it "cannot install plugin" `_café-helper` from my marketplace?**

Claude Code identifies a plugin by an id of the form `plugin@marketplace`, built from the entry's `name` and the marketplace's `name` in `marketplace.json`. Each half is limited to the letters a-z and A-Z, digits, `.`, `_` and `-`, and its first character has to be a letter or digit. Your name breaks both rules: `é` is outside the allowed set, and it opens with `_`. Something like `cafe-helper` works.

`claude plugin validate` reports this as an Error. When the entry is at fault, the message ends with `Change this entry's "name".` When the marketplace name is the bad half, it begins `Claude Code cannot install plugins from marketplace "x".` and ends with `Change the marketplace's "name".`